**The error type alone never names the billing problem**

Catching an error in an Anthropic SDK gets you only part of the way to the cause of a linked billing refusal (Claude Platform OAuth, beta). Outside Go, a class stands for a whole HTTP status, so two different `403` refusals land in the same catch block. Go is broader still, with `*anthropic.Error` for all statuses and `StatusCode` to separate them. The specific code comes from an accessor: `getErrorCode()` in PHP, `errorCode()` in Java, `ErrorCode` in C#, `errorCode` in TypeScript, `ErrorCode()` in Go, and `error_code` otherwise.